**Evidence from both sides of an MCP call**

Two places can show that an agent in Claude Managed Agents reached an MCP server under its own identity. The server's logs or dashboard, when it provides them, reveal which agent the call was attributed to. The session's events show the tool's output in an `agent.mcp_tool_result` event. To produce this evidence, ask the session for something that needs a server tool and approve the call if approval is required. That procedure tests a `wag` credential, used for workload authorization grants in beta.